A team auditing its Claude Haiku 4.5 code before a move to Claude Haiku 5.5 can work through five questions. Does any request set `budget_tokens`? Does it send `temperature`, `top_p`, or `top_k`? Does `messages` end on an assistant turn? Is `computer_20250124` among the tools? Are past turns edited while thinking blocks get sent back? The first, third, and fourth cases produce errors, the second can produce one, and the last invalidates the thinking blocks. Together these are the five breaking changes of Claude Haiku 5.5.